# Worked example: one bug fix through the Claude Code GitHub Action

Priya maintains a repository that uses the Claude Code GitHub Action (`anthropics/claude-code-action`), which lets Claude act on issue and pull request comments. She wants a date-parsing bug fixed.

**First attempt.** She comments `/claude fix this`, and nothing happens. The action responds only when the comment contains `@claude` as a complete word, so `/claude` fails, and `@claude-bot` would fail too. Her workflow doesn't set `trigger_phrase`, the input that changes the phrase, so the default `@claude` applies.

**Ruling out other causes.** Priya runs through the other checks for a silent Claude. The GitHub App is installed on the repository, workflows are enabled, and the API key is set in repository secrets, where an OAuth token would also go. She has write access, which the commenting user needs apart from some exceptions to who can trigger runs.

**A better request.** Her new comment reads: `@claude the date parser rejects two-digit days; fix it and add a test`. Specific requests mean fewer turns, which saves both GitHub Actions minutes and tokens. For the same reason, she adds an issue template so that future reports arrive with context up front, and she trims `CLAUDE.md`, the project standards file, because Claude reads it on every run.

**The missing CI run.** Claude pushes a commit, but the test workflow stays idle. Priya opens its triggers and finds only a `schedule` entry. A CI workflow has to listen for the events that Claude's pushes produce, such as `push` or `pull_request`, so she adds them.